The Claude Code GitHub Action, which runs Claude Code in a repository's workflows, offers two setup paths. Quick setup means running `/install-github-app` from Claude Code, and the command sets up the authentication secret and the workflow files for you. Manual setup means doing the steps yourself: install the Claude GitHub App, add the secret, and copy the workflow file into the repository. Admin access to the repository is required for either path.